**A change to a resource you never mentioned**

You sync one Claude Managed Agents agent file, and the preview lists a skill and an environment as well. Two behaviors can explain it. The skill may be referenced by the agent file, and references are followed, applied in dependency order and resolved to IDs. The environment may be listed in `claude-lock.json` from a previous run, which brings it into the plan too. Both are normal for `ant apply` in the Anthropic CLI (2.18.0 or later). A coding agent that sees the plan touch something it did not write should stop and ask the user.